**What to do between finishing an MCP charter and pushing it**

With the placeholders replaced, the charter file of a Model Context Protocol (MCP) working group or interest group still has one step ahead of it before the push. The order is to fill in the file, run a command in the `modelcontextprotocol/modelcontextprotocol` repository, push, and open the pull request. The command that precedes the push is this one:

```
npm run prep
```